**Q: `claude --bg -p` errors out for me. Why? Also, can I sign in from agent view?**

Claude Code v2.1.198 began rejecting `claude --bg` with an error when it's combined with `-p` or its long form `--print`. Use `--bg` for a background session without either of those flags.

Signing in changed in that same version. `/login` began running in agent view, where it opens the sign-in dialog. Agent view is the Claude Code screen, opened with `claude agents`, where you dispatch and monitor background sessions that run without a terminal attached. The feature is in research preview.